**Q: I've heard there's a Claude skill for putting Zoom meetings into a website. What is it called, and where does it live?**

It is called `zoom-meeting-sdk-web`. The skill belongs to the partner-built Zoom plugin in the GitHub repository anthropics/knowledge-work-plugins, and its file is `partner-built/zoom-plugin/skills/meeting-sdk/web/SKILL.md`. Its subject is the Zoom Meeting SDK for Web, which embeds Zoom meeting capabilities into web applications. The skill explains the SDK's two integration options, the full-page Client View and the embeddable Component View. It also includes setup for SharedArrayBuffer, which the SDK needs for HD video, gallery view and virtual backgrounds.